`context: fork` is a frontmatter setting for a Claude Code skill that runs the skill in an isolated subagent. The companion field `agent` selects which agent type is used when the skill is forked. The claude-automation-recommender skills reference, part of the claude-code-setup plugin, shows the pair in the frontmatter of `SKILL.md` with Explore as the example agent type:

```yaml
context: fork                   # Run in isolated subagent
agent: Explore                  # Which agent type when forked
```